**What practical advice does the Engineering plugin's incident-response skill give for writing during and after an incident?**

The incident-response skill in Anthropic's Engineering plugin ends with three tips. The first is "Start writing immediately": don't wait for complete information, and update as more is learned. The second is "Keep updates factual", which means stating what is known, what has been done and what's next, with no speculation. The third is "Postmortems are blameless", so the write-up produced after resolution focuses on systems and processes, not individuals. The first two tips work together, since an early update can be incomplete while still containing only facts.